Yuki, a researcher, opens Claude Code once each morning with the MCP discovery cache on. Her remote server shows the `cached` status after a coffee break, but every morning it connects at startup as if no cache existed.

Her entry expires overnight. `MCP_DISCOVERY_CACHE_MAX_STALE_S` sets the maximum age, in seconds, of a discovery-cache entry, and the default is 14400, or 4 hours. At a start where the entry is older than that, Claude Code discards it and connects the server at startup, as it does with the cache off. Two days covers her schedule:

```bash
export MCP_DISCOVERY_CACHE_MAX_STALE_S=172800
claude
```

Claude Code caps the value at 7 days. Before v2.1.238, the default was 86400, or 24 hours, and Claude Code didn't cap the value.